**`list_models: false` on Amazon Bedrock**

`list_models: false`, under `inference:`, makes a self-hosted Claude Managed Agents server skip reading Amazon Bedrock's model lists.

```yaml
inference:
  provider: bedrock
  region: us-east-1
  list_models: false
```

Without that line, the server reads the lists so that agents can use a model newer than the server's release. That read requires the signing AWS identity to hold `bedrock:ListFoundationModels` and `bedrock:ListInferenceProfiles` on resource `*`.